**What to edit when a script that sent PNGs must send PDFs**

Suppose a Python script sends a PNG to Claude through the Claude API and now has to send a PDF. Three edits affect what is sent: the script opens a `.pdf` file in place of a `.png` file, `"document"` replaces `"image"` as the content block's type, and `"application/pdf"` replaces `"image/png"` as the media type. A fourth edit serves readability alone, since a variable called `image_bytes` no longer describes its contents and is better named `file_bytes`.

```python
{"type": "document", "source": {"type": "base64", "media_type": "application/pdf", "data": file_bytes}}
```